**My Claude Code marketplace is just a JSON file on our web server. Why can't its plugins point at folders next to it?**

That limit comes from the source type. A marketplace source tells Claude Code where to fetch a plugin marketplace's `marketplace.json` file. When the type is `url`, the `url` field is a direct link to that file, and Claude Code downloads the one file and nothing around it. A relative-path plugin source resolves from the marketplace root directory, and those neighboring folders are never downloaded, so plugins in a `url` marketplace can't use relative paths. Give each plugin entry a remote source of its own, such as a `github` plugin source. If the marketplace lives in a repository, you can register it with the `git` marketplace source type, where `url` names a git repository to clone.